The latest 3.5 addendum is part of the detailed documentation for the Claude 3 models, which is at https://www.anthropic.com/claude-3-model-card. Details on the Claude 2 models are at https://www.anthropic.com/claude-2-model-card. Both addresses end in `model-card` where a link such as https://www.anthropic.com/claude-4-system-card ends in `system-card`, and the titles match that difference: these two documents are the Claude 3 Model Card and the Claude 2 Model Card.